Freed storage quota does not mean that an expired file is gone. When a Claude Files API file expires, you lose API access to its content and it stops counting against your quota, yet the content may be kept for a limited time for safety review before it is permanently deleted. Metadata lingers for up to 30 days as well. If you want a file deleted ahead of schedule, or an expired file's metadata removed without waiting out that window, send `DELETE /v1/files/{file_id}`.